**My held-out cases are ones I authored privately as a sanity check. I figured they're exempt from the round directories in a Claude hill-climb. Right?**

They aren't exempt. An eval hill-climb (`/claude-api hillclimb`) records each round in a `vN/` directory, which holds files such as `results.jsonl`, `summary.json` and `traces/`. Any number that you will report has to land in that recorded layout, and the rule explicitly covers privately authored held-out cases along with their raw results.

Having them only in a run log doesn't satisfy it. If you intend to cite how a variant did on your own held-out cases, put those cases and their raw results in the `vN/` layout first. On an ephemeral machine, also copy `vN/` to storage that outlasts it.